Priya runs support tooling for a furniture retailer. Her reply-drafting bot writes much better answers when she includes a long style guide and a dozen sample replies, but she keeps trimming them out because sending all that text with every ticket feels wasteful.

Prompt caching in the Claude API fits her case. It stores context from a prompt and reuses it on later requests, which makes it more practical to keep detailed instructions and example responses in place. That extra material helps improve every response Claude generates. In the Anthropic Python SDK, she marks the block that stays the same with `cache_control`:

```python
content = [
    {
        "type": "text",
        "text": style_guide_and_examples,
        "cache_control": {"type": "ephemeral"},
    },
    {"type": "text", "text": ticket_text},
]
```

The first request creates the cache entry, and later requests with the same marked content read from it.